**A silent one-level drop in effort**

Consider a service on Claude Sonnet 5.5 that never specified effort and changes only its model ID to `claude-opus-5-6`. Its Messages API calls used to run at `high` and now run at `medium`, the Claude Opus 5.6 default. The same shift affects code coming from Claude Sonnet 5 or from Claude Opus 5, 4.8, 4.7, 4.6 or 4.5. The team can compare a few levels or pin `high` explicitly. The setting for this is `output_config.effort` (Java, PHP: `outputConfig.effort`; C#, Go: `OutputConfig.Effort`), added to the request body:

```json
"output_config": { "effort": "high" }
```